Suppose sandboxed commands in a Python Agent SDK session should not modify a project's `.env` file. Take the file's absolute path and add it to the sandbox settings, in the `denyWrite` list nested inside `filesystem`. The restriction concerns writes made by sandboxed commands, so the sandbox needs to be turned on with `"enabled": True`.

```python
sandbox_settings = {
    "enabled": True,
    "filesystem": {"denyWrite": ["/home/user/project/.env"]},
}
```